An engineering manager wants an onboarding map of her repository, but a blank screen would not help newcomers who don't yet know what the parts are called. The concept-map template of the playground skill, from the Playground plugin in Anthropic's anthropics/claude-plugins-official repository, covers this for the playground, a self-contained interactive HTML file. For codebases or domains, it tells Claude to pre-populate the map with real data. That means 15-20 nodes for key concepts, with real file paths and short descriptions, and 20-30 pre-drawn edges for relationships based on the actual architecture. Each node also carries a knowledge level of Know, Fuzzy or Unknown. The template defaults all of them to "Fuzzy" so that the user adjusts from there.